**Knowing which connector tools to block for an organization**

Blocking a connector's in-conversation app for everyone on a Claude Team or Enterprise plan means setting each interactive tool to **Blocked**, so the Owner needs to know the tools' names before starting. That preparation happens outside the admin pages, in the Owner's personal list of connectors at https://claude.ai/customize/connectors/yours. After opening the connector there, the Owner finds the names to record under the **Interactive tools** heading.